**Preferred and discouraged forms in new anthropic-sdk-python code**

The style notes in CLAUDE.md, the contributor guide for Anthropic's Python SDK (Python 3.10 or later), often pair an accepted spelling with a rejected one.

| Topic | Preferred | Discouraged |
|---|---|---|
| Unions | `X \| None`, `X \| Y` | `Optional[X]`, `Union[X, Y]` |
| Generics | `list[str]`, `dict[str, Any]`, `tuple[int, ...]`, `set[str]`, `type[T]` | `List`, `Dict`, `Tuple`, `Set`, `Type` from `typing` |
| Accepted shapes | a Protocol | `Any`, `object`, `cast(Any, ...)` unless absolutely necessary |
| Suppressions | `# pyright: ignore[reportX]` with an obvious reason | file-wide pyright pragmas |
| Newer features | `typing_extensions` backports | code gated on the Python version |
| Base class names | `BaseX`, as in `BaseClient` and `BaseAPIResponse` | `XBase` |
| Abstract members | `@abstractmethod` | a body raising `NotImplementedError` |

Several conditions go with the table. The modern syntax applies to new code, and existing code isn't churned merely to convert it. Abstract base classes (ABCs) such as `Iterable`, `Iterator`, `Callable` and `Mapping` are imported from `collections.abc`. Every TypeVar gets a `bound=`, apart from one meant to be fully generic, like `_T`.

Backports win because a version gate is easy to miss when the minimum Python version moves. Placing an import under `TYPE_CHECKING`, or quoting an annotation, is reserved for a real import cycle or an optional dependency.

Public and internal classes differ too. A public class declares its attribute types above `__init__`, while an internal one may simply assign them there. Internal helpers whose constructors take several arguments make them keyword-only, which prevents swapping them by position.